**Super.com in the Claude Marketplace: An Overview**

The Claude marketplace includes a listing for Super.com, published at claude.com/marketplace/plugins/super-com. Its tagline reads "Compare hotels and find the lowest rate," and its stated purpose is to let a person find hotel deals on Super.com without leaving Claude.

The listing names two kinds of request. One is narrow: the user already has a hotel in mind and asks for the cheapest room there. The other is broad: the user has a destination in mind and asks to compare prices across the whole city in order to find the best value.

According to the listing, the results that come back carry more than a price. They include four further items:

- the hotel's rating
- its amenities
- photos
- a direct booking link

These details are meant to support comparison. The listing describes a sequence in which the user weighs the options inside Claude and then makes the booking on Super.com. The search and the comparison take place in the conversation with Claude, and the booking link leads to Super.com, where the reservation is made.